**Admin API script worked earlier, now 401**

*I logged in with `ant auth login --profile admin` and `org:admin` scope, exported a token, and my Admin API calls worked. Now it's 401s. Did someone revoke me?*

Check expiry first. The OAuth tokens from an interactive `ant` CLI login are short-lived, and the value in your shell is a copy taken at export time. When Anthropic's Admin API answers 401, run the export again:

```bash
export ANTHROPIC_AUTH_TOKEN=$(ant auth print-credentials --profile admin --access-token)
```

That same command is how the token reaches your tools after the login: the default SDK client and the CLI both read `ANTHROPIC_AUTH_TOKEN` automatically. Keep `ANTHROPIC_API_KEY` unset in that shell, since the API key wins when both variables are set.